# The life cycle of an Admin API key

An Admin API key lets a program manage and report on an organization through APIs such as the Admin API and the Compliance API. It can't call Claude. Two kinds exist. A Console Admin API key belongs to a Claude Console organization (`platform.claude.com`), and an Enterprise Admin API key serves a Claude Enterprise organization (`claude.ai`), reaching whatever its scopes allow.

An Enterprise Admin API key has no expiry date. Time alone never retires it, so a team that wants a fresh secret has to replace the key itself.

Replacement follows one sequence for both kinds:

1. Create a new key.
2. Move the program over to the new key and confirm that its calls succeed.
3. Delete the old key.

The opening step has no special procedure of its own. You make the replacement the way you make any key for your kind of organization: the Claude Console key-creation steps for a Console organization, or the Claude Enterprise steps for an Enterprise one. In claude.ai, that means choosing every scope up front, because a scope can't be added to the key later, and storing the secret when it appears, because the full secret is shown only once. A key that also reads other organizations is the exception and falls under the rules for Centralized Management.

The closing step splits by kind as well. A Console Admin API key is deleted in the Claude Console, while an Enterprise Admin API key is deleted in claude.ai.

Organizations on Claude Models on Google Cloud (Anthropic managed) or Claude Platform on AWS use that platform's credentials instead of an Admin API key.